The Binder Gauntlet guide, part of Anthropic's `anthropics/life-sciences` repository, asks that a design report describe each number accurately. Interface scores measure a predictor's confidence in a modelled interface. Developability numbers are descriptors shown against reference proteins, and they carry no pass or fail where the literature gives no threshold. A good report does not call any design a binder and does not rank designs by "affinity". The last section of the validation dossier lists what was not assessed.